**`toolset_name` / `toolsetName` on an instance: matching calls by hand**

Each instance of Claude's beta browser or computer toolset has a `toolset_name` (TypeScript SDK: `toolsetName`). A loop that you write without the tool runner compares it with the `toolset_name` on an incoming call, then answers through `tool_result` (TypeScript: `toolResult`) on the instance that matches. The loop also handles failures itself. Within each turn it keeps one failure record for the browser and another for the computer, and it answers a skipped call with the skipped-call text belonging to that call's toolset.